**Updating museum signage from a web page in Python**

Staff at a science museum retype opening hours from the museum's website into a desktop signage editor. A Python script can hand that chore to Claude Opus 5.6 with the Python SDK's browser and computer toolsets, both in beta.

`MyBrowser` and `MyDesktop` are the developer's own driver classes, built on a browser `backend` and a `display`. The developer also writes `url_policy`, which is called before each `navigate` to a URL, and `confirm`, which approves or refuses each call. One `with` statement opens both instances, and the tool runner runs the loop:

```python
with (
    MyBrowser(backend, url_policy=url_policy) as browser,
    MyDesktop(display, confirm=confirm) as desktop,
):
    runner = client.beta.messages.tool_runner(
        model="claude-opus-5-6",
        max_tokens=1024,
        tools=[browser, desktop],
        messages=[
            {
                "role": "user",
                "content": "Copy the opening hours on example.com into the signage editor.",
            }
        ],
        stream=True,
        run_tools_eagerly=True,
    )
    for stream in runner:
        print(stream.get_final_message())
```

Combined with streaming, `run_tools_eagerly=True` lets a call start before the response ends.